**"Account creation is blocked" in Claude with Okta SSO**

"Account creation is blocked" is a symptom of an Okta SSO/SCIM email mismatch, which affects Claude Enterprise plans and Console organizations using SCIM provisioning. Single sign-on authentication succeeds, but Claude cannot find a provisioned account with a matching email. When the organization restricts organization creation, which is the recommended setting, the person is blocked entirely and sees this message. Without that restriction, the same mismatch has a different outcome: the person bypasses the organization and creates or lands on a free personal account instead of their provisioned seat.